**We've set `replacesBuiltinTools` so our MCP server handles web fetch in Claude Desktop on 3P. Is that everything, and do our rules now target the server's tool name?**

There is one more setting, and the rules keep their name. `replacesBuiltinTools` on a `managedMcpServers` entry routes Claude's web fetch through a tool of that server. Also list `WebFetch` in `disabledBuiltinTools` to cover older versions, Claude Code outside the app, and groups that don't have the server.

Rules and hooks are still written on `WebFetch`. If you have a `domain:` deny or ask rule, your replacement tool must return `destination_url` in its structured content.